Code that parses an organization's rate limits from the Claude API reads two top-level fields in the response of the beta endpoint `GET /v1/organizations/rate_limits`: the array `data` and the cursor `next_page`. Each item in `data` covers one rate-limit group and has an `id`, a `group`, its `limits`, its `models` and a `type` fixed at `"rate_limit"`. That item is called a `BetaOrganizationRateLimit`. One item, filled with placeholder values, looks like this:

```json
{
  "id": "id",
  "group": {
    "id": "id",
    "display_name": "display_name",
    "type": "model_group"
  },
  "limits": [
    {
      "type": "type",
      "value": 0
    }
  ],
  "models": [
    "string"
  ],
  "type": "rate_limit"
}
```